Public client is the term for an app that sends no client assertion when it uses signing in with Claude (beta). From the set of client authentication parameters, it supplies `client_id` and nothing more. This doesn't narrow its choice of authorization request. It can make a standard request, with the parameters in the query string, or a pushed authorization request, with the parameters in the request body.